Anthropic's Marketing plugin, from the anthropics/knowledge-work-plugins repository, provides seven slash commands, each typed with a leading slash to start a marketing task. They are `/draft-content`, `/campaign-plan`, `/brand-review`, `/competitive-brief`, `/performance-report`, `/seo-audit` and `/email-sequence`. The plugin is primarily designed for Cowork, Anthropic's agentic desktop application, and also works in Claude Code.